**Mocking several MCP tools with one file in a Claude Code plugin eval**

When multiple tools of the same MCP server should share one set of simulated behavior in a Claude Code plugin eval, a single agent-type mock can cover them, listing their names under `tools:`. Per-tool `<tool>.md` mocks still override it for their own tool. Input checks written with `expect:` should go on those per-tool files, because placing one in the shared mock breaks loading whenever more than one tool is listed. The shared file, optional in `claude plugin eval` (v2.1.269 or later), is `mocks/<server>/_server.md`.

```markdown
---
type: agent
tools: [add_note, search_notes]
---
Remember notes added earlier and return them in searches.
```